The AutoRFP.ai connector lets a user check on request for proposal (RFP) work from within a Claude conversation. Its marketplace listing says that the user can ask what's outstanding across current RFP projects, list the questions still waiting on answers, and search every record in the content library, all without leaving the conversation. An AutoRFP.ai account is needed.